Both sides of a pet-boarding booking assistant are standing still. The agent asked for kennel availability and paused, while the backend noticed the pause and politely waits for the agent to resume.

In Claude Managed Agents, a `session.status_idle` event with `stop_reason.type` set to `requires_action` hands the next move to the client. The agent is waiting for a client-side event: a `user.tool_confirmation` that allows or denies a call, or a `user.custom_tool_result` for a tool the client runs, such as the kennel lookup. The backend sends it with `client.beta.sessions.events.send()` in the TypeScript SDK and stays in its stream loop.

One exception applies to self-hosted sandboxes. If no `agent.tool_use` or `agent.mcp_tool_use` evaluated as `ask` and no `agent.custom_tool_use` is pending, the worker failed its claimed work item. Waiting there never ends; surface the failure, fix the host, and send `user.interrupt` to re-queue the work.